A junior developer at a logistics firm is writing a script to list the people in a group called "Dispatchers". He is about to type the word `Dispatchers` into the URL and asks a colleague whether that is the right value.

It is not what the Claude API asks for. The List Compliance Group Members endpoint, `GET /v1/compliance/groups/{group_id}/members`, takes one path parameter, `group_id`. It is a string holding the group's tagged ID, an identifier such as `rbac_group_abc123`. The ID goes in the path itself, between `groups/` and `/members`:

```bash
GROUP_ID=rbac_group_abc123
curl https://api.anthropic.com/v1/compliance/groups/$GROUP_ID/members \
    -H 'anthropic-version: 2026-10-21' \
    -H "Authorization: Bearer $ANTHROPIC_COMPLIANCE_API_KEY"
```

He replaces the sample value with the tagged ID of the dispatchers' group.